Software you build and people you employ reach a private Model Context Protocol (MCP) server through separate products. If the user of the server is a Messages API app or a Managed Agents agent, you want MCP tunnels on Claude Platform, which are in research preview. If the users are organization members chatting with Claude in claude.ai, you want MCP tunnels in Claude Enterprise. In both cases the tunnel is Claude's path to the server in your network.